Two parts of a Managed Agents design need rethinking before it moves to Anthropic's Claude API on a Google Cloud project. If the design runs a pre-built worker set up with an environment key, that path is closed, and the team has to write its own self-hosted worker. If it relies on an MCP tunnel, that feature is unavailable. Both restrictions belong to Claude Models on Google Cloud (Anthropic managed), where Managed Agents sessions and deployments themselves do work.